**Decision Guide: LlamaParse or LiteParse?**

The makers of LlamaParse, a document plugin in the Claude marketplace, offer two parsers. LlamaParse is the main service, and LiteParse is their open-source parser. The plugin exposes LiteParse to Claude through a tool named `parseWithLiteParse`. The questions below follow the guidance in the LlamaParse listing.

**1. How is the page laid out?**
Multiple columns or nested sections point to LlamaParse. Its listing says that such layouts call for dedicated layout parsing and that text extraction alone does not cover them. A straightforward single-column page keeps LiteParse in consideration.

**2. Does the document contain embedded visuals?**
Charts, images, and tables also point to LlamaParse. According to the listing, getting accurate numbers from these elements requires structured visual parsing. LiteParse is described as working well where there are no tables or charts to interpret.

**3. How good is the copy?**
For a low-quality scan or handwritten material, choose LlamaParse. The listing states that these need specialized document processing beyond what general-purpose models provide. Scanned pages fall outside the conditions given for LiteParse.

**4. Is it a text-heavy PDF that cleared all three checks?**
That is the case the listing describes for LiteParse: a PDF made mostly of text, set in a simple single column, with no tables, charts, or scanned pages.

| Document | Parser indicated |
|---|---|
| Two-column report with nested sections | LlamaParse |
| Single-column PDF that includes a table | LlamaParse |
| Poorly scanned, handwritten form | LlamaParse |
| Single-column, text-only PDF | LiteParse |

One table, chart, or scanned page is enough to move a document outside the profile stated for LiteParse.